A backend engineer at a veterinary-records company automates reports under a service account, and he would like the new job that collects daily Claude Code numbers to run the same way instead of on a Console Admin API key.

The Claude Code Analytics API, part of the Admin API on the Claude API, allows this with one condition. A service account key or a personal key can authenticate only if it is scoped to the organization. A key scoped to a single workspace won't work, whoever owns it.

He also has to consider permissions. A service account key has the permissions of its service account, and a personal key has the permissions of its user, so the job acts with whatever that account has been granted. The other accepted credentials are a Console Admin API key and an access token with the `org:admin` scope.